**Vault (Claude Managed Agents): definition**

In Claude Managed Agents, a beta feature of the Claude API, the vault is the resource that holds credentials which Anthropic manages on the developer's behalf. Two categories of credential go into it: MCP credentials and `environment_variable` credentials. Each secret inside a vault is an individual credential. The resource lives under `/v1/vaults`, and a session gains a vault when the developer attaches it through `vault_ids`.